The Google Docs, Sheets, and Slides connectors, released by Anthropic in beta on October 6, 2026, let Claude create and edit Google files from a chat. The user pastes a Google file link or asks for a Google doc, sheet, or deck, and on supported setups the file opens in a pane beside the conversation. Claude's access matches the user's existing Google sharing permissions.